**Claude Tag notice: "turned off for this workspace or channel"**

The notice "These settings aren't applied while Claude Tag is turned off for this workspace or channel; the org-wide Enable Claude Tag setting doesn't override that. They're saved and will take effect once it's turned back on." means the Slack workspace, or the channel's workspace, was turned off on its own. The Team plan's **Respond in channels** switch doesn't override that. While a Team organization has that single switch, the admin page has no control for the workspace setting.